Ten thousand tokens' worth of text on Claude Sonnet 4.6 would come to around 13,000 tokens on Claude Opus 4.7, though the precise count shifts with content and workload shape. An increase of approximately 30% applies to Claude 4.7 and later models and to Claude Mythos Preview, relative to Claude Sonnet 4.6 and earlier models. Its cause is the newer tokenizer in those later models, which also contributes to their improved performance on a wide range of tasks.